**Q: Going from the last 0.2.0 beta of the Go SDK to 1.0.0 should be a drop-in bump, right? I figured the breaking work was finished during the betas.**

It wasn't finished. Version 1.0.0 of the Anthropic Go SDK (anthropic-sdk-go), released on 2025-05-21, had two breaking changes of its own: it renamed the variant constructors, and it removed "is present". Code that relies on the old constructor names or on "is present" needs updating for 1.0.0.

If your code is older still, there is an earlier break to cross. Version 0.2.0-beta.1 (2025-03-25) was the breaking migration to v2. Version 0.2.0-beta.4 (2025-05-18), between those two, also carried breaking changes.